**When a Claude Code plugin manifest points at nothing**

A plugin's `plugin.json` manifest can give paths for components such as `skills`, `agents`, `hooks`, and `commands`. Should one of those paths lead nowhere, Claude Code reports it under `/plugin` on the **Errors** tab in the form `<component> path not found: <path>`. A bad `commands` entry thus yields `commands path not found`. Two repairs work: edit the manifest so the path is right, or create the directory it names. Run `/reload-plugins` in the session once you've done either.